A Plugin object in an example response from the Claude API's List Plugins endpoint (`GET /v1/organizations/plugins`, Claude Enterprise organizations only) has `type: "plugin"` and an `id` prefixed `plugin_`. Its other fields are `name`, `display_name`, `description`, `components`, `content_scan`, `created_at`, `created_by`, `updated_at`, `owner`, `marketplace_id`, `manifest_version`, `latest_version_id`, `served_version_id`, `served_version_pinned`, `reach`, `organization_installation_preference` and `organization_installation_preference_inherited`. The `components` array there holds an entry of type `skill`, and `content_scan` contains `assessment`, `reason` and `status`:

```json
"content_scan": {
  "assessment": "warn",
  "reason": "credential_exposure",
  "status": "completed"
}
```